**The `session.status_*` events in Managed Agents on Amazon Bedrock (beta)**

Four `session.status_*` event types describe a session's state:

- `session.status_running`: the session is active and the agent is working.
- `session.status_idle`: the agent has paused and is awaiting user input.
- `session.status_rescheduled`: the session is recovering from an error state and is rescheduled for execution.
- `session.status_terminated`: the session has ended, through either an error or completion.

All four are values accepted by the `types[]` filter of `GET /anthropic/v1/sessions/{session_id}/events`.